For a spring fundraising drive, a charity's volunteer coordinator must assign several phone lines to an automated calling agent, pull one retired line off it, and record some new people to reach. She would prefer to ask her AI assistant to handle this.

The charity's agent runs on Synthflow, a service for AI voice agents that make and take calls. Its connector in the Claude marketplace lets users organize phone numbers and contacts, and these tools apply. For the lines, there are `attach_phone_numbers_to_agent_pooling` and `detach_phone_number_from_agent_pooling`; the first name is plural and the second singular. Phone books have `create_phone_book` and `delete_phone_book`, and a new contact is made with `create_contact`. The connector can make such changes on the user's behalf, and its listing says that destructive actions like deletions are clearly marked and confirmed.